**Reading the level back after saving an agent**

To log which effort level a newly saved Claude Managed Agents agent has, read the `type` key of an object and do not expect a string. A level submitted as `"high"` is returned as `{"type": "high"}`. The log may also show model settings that the caller never sent, since defaults are supplied for whatever was left out. Both effects come from the way the agent create and update responses echo the `model` object and its `effort` field.